**Daily buckets are still the default once I leave Claude Enterprise `cost_report`, aren't they?**

They aren't. On the legacy `usage_report` and `cost_report` endpoints, `bucket_width` defaults to `1d`. In the Usage and Cost Analytics API (beta), the parameter is named `time_bucket_width`, takes the same values, and is optional with no default. Omit it and you get whole-range totals, so pass `time_bucket_width=1d` to keep daily rows.

Two rules are also tighter. First, `ending_at` is required whenever you send `time_bucket_width`, whereas the two legacy reports let you leave it out. Second, per-minute (`1m`) buckets can span at most 24 hours per request, down from up to 31 days on those reports.